**Code review question: a colleague's request to Claude Haiku 5.5 asks for JSON output, passes our `get_exchange_rate` tool, and sets thinking to `disabled`. Approve?**

Ask for one change first: switch that request to adaptive thinking. With thinking off, Claude Haiku 5.5 can skip a tool call that it needs when the output is JSON. In your case, that could mean a JSON reply written without the exchange-rate lookup having happened.

The guidance for the Claude API is to use adaptive thinking whenever a request combines JSON output with tools that you define yourself. Replace `{"type": "disabled"}` so that the field reads:

```json
"thinking": {"type": "adaptive"}
```